Sergei, a retired engineer taking an evening astronomy course, has been photographing his monitor with his phone to save the orbit drawings Claude makes during their chats. The photos are blurry, and they can't preserve the slider that made the idea clear.

Claude offers two built-in ways to keep an inline visual, the diagram, chart or interactive piece it builds inside a chat answer. Hovering over the visual brings up the options. Copy as image copies it so that he can drop it into his notes next to the concept. Save as Artifact keeps the interactive version, so he can reopen the sliders later or keep the visual past the conversation.

For a picture beside his written notes, Sergei should choose Copy as image. For the version he wants to drag again before the next class, he should choose Save as Artifact.